The `sec-default` mod, the Claude Code plugin that shields an organization's configuration from plugins a person installs, is seated outermost under certain conditions. Those conditions are a machine with managed settings or a managed-mcp.json, a Team or Enterprise organization, or anywhere the HIPAA mod is on, in which case `sec-default` sits right behind that mod. Once seated, it keeps that place from then on for the session. All of this holds unless managed `prependPlugins` says otherwise.